**Silencing the renewal refusal message in self-hosted Claude Code sessions**

A session on a self-hosted runner, in the Team and Enterprise public beta, can display the message `The server has refused to renew this session's access to the model`. Runners on Claude Code v2.1.319 or later can be told not to post it by setting an environment variable on the runner:

```bash
export CLAUDE_RUNNER_DISABLE_RENEWAL_WARNING=1
```

Once `CLAUDE_RUNNER_DISABLE_RENEWAL_WARNING` is `1`, each refusal leaves the runner holding its next request until the following scheduled renewal.